**To rebuild a leaf for an Access Transparency event, can I just serialize the JSON however my library does it? Or is there a rule?**

There is a rule: leaves in Anthropic's Access Transparency transparency log (beta, read through the Compliance API) use RFC 8785, the JSON Canonicalization Scheme, published at https://www.rfc-editor.org/rfc/rfc8785. A leaf is the entry an event becomes in the log's Merkle tree. When your verifier rebuilds one, canonicalize the JSON according to that RFC.

Canonicalization is only part of the rebuild. The first byte of a leaf entry is the leaf version, which says which set of fields the leaf commits to, and one log can hold leaves of more than one version. With Anthropic's verifier, `axt-verify`, you need a release that rebuilds the newest version your log writes.